# Code review: logging advisor consultations in Claude Managed Agents

**Context.** The agent has an advisor, a more capable model that it consults mid-turn (beta header `managed-agents-2026-04-01`). This Python change tries to log each consultation from the session's event stream.

```python
for ev in stream:
    if ev.type == "agent.tool_use":
        print("advisor consulted")
    elif ev.type == "agent.thread_message_received":
        print("".join(b.text for b in ev.content))
```

**Comment 1: wrong event.** A consultation does not arrive as `agent.tool_use`. The primary stream reports it as a thread lifecycle for `anthropic.advisor`: `session.thread_created`, then `session.thread_status_running`, `agent.thread_message_received`, `session.thread_status_idle` and finally `session.thread_status_terminated`. Detect the start with `session.thread_created`, and take the thread ID from `ev.session_thread_id`.

**Comment 2: filter by name.** The field differs between the two events. Check `ev.agent_name` on the creation event and `ev.from_agent_name` on the message event, comparing each with `"anthropic.advisor"`.

**Comment 3: handle redaction.** The advisor model's policy can withhold the content, in which case the delivery holds a block of type `"redacted"`. Look for that type first, and join only blocks of type `"text"`.

**Suggested revision:**

```python
BETAS = ["managed-agents-2026-04-01"]

def advice_text(content):
    if any(block.type == "redacted" for block in content):
        return "[redacted advice]"
    return "".join(block.text for block in content if block.type == "text")

with client.beta.sessions.events.stream(session.id, betas=BETAS) as stream:
    for ev in stream:
        if ev.type == "session.thread_created" and ev.agent_name == "anthropic.advisor":
            print("consulting advisor", ev.session_thread_id)
        elif (ev.type == "agent.thread_message_received"
              and ev.from_agent_name == "anthropic.advisor"):
            print(advice_text(ev.content))
        elif ev.type == "session.status_idle":
            break
```

The last branch ends the loop once the session goes idle.